When Anthropic has verified the identity of a plugin's developer, the Claude marketplace marks that plugin as Verified, a value shown in the listing's developer tier field. One plugin with this tier offers optional Qodo rules discovery and standards administration workflows and sits in the Engineering and Code categories. That Verified plugin is Qodo Standards.